**Bundled dataviz skill: APCA contrast**

The dataviz skill bundled with Claude Code was updated in version 2.1.309 (October 22, 2026) in three ways. It began accepting APCA as a measure of text contrast, while keeping WCAG 2 ratios where AA conformance is required. Its palette validator scripts gained a function for the new measure. It also started saying whether a label inside a colored chart fill should be white or near-black.

```
apca(text, background)
```